A developer comparing versions of a Claude-powered log-triage agent usually looks over the results afterwards and deletes zeros that seem like glitches. A colleague points out that she picks them after seeing which version is ahead.

Eval hill-climbing, the practice of improving an app through repeated runs of a fixed eval, handles this with a pre-registered scrub predicate: a rule for excluding anomalous zeros that is written down before any scores exist. An example is an attempt that completed with score 0 at a wall-clock time and request count far below the task's normal floor. Deciding in advance keeps the outcome from influencing which attempts get removed.

She fixes the rule, runs the round, and applies it as written. Her report shows two results, raw with every attempt counted and scrubbed with the matching zeros removed.